Nick Khami, an engineering manager at the developer documentation platform Mintlify, described his team's use of Claude in Anthropic's case study on the company. "Everyone on our team is writing far more code using Claude than they are manually," he said. Khami added that Mintlify's engineers found Claude the best for programming and that everyone preferred it to all the other models they had tried.